The `promptCacheTtl` setting (Claude Code v2.1.242 or later), which sets the prompt cache lifetime for the main conversation, ranks third among four controls. From highest to lowest precedence:

1. `FORCE_PROMPT_CACHING_5M`, which overrides everything else
2. `CLAUDE_CODE_PROMPT_CACHE_TTL`
3. the `promptCacheTtl` key in a settings file
4. `ENABLE_PROMPT_CACHING_1H`

So the key beats `ENABLE_PROMPT_CACHING_1H` but loses to the two per-session overrides listed above it.